**A colleague's comment showed that my contract review in Claude Docs needs fixing. Do I have to rewrite that part by hand?**

You don't have to. Reply in the comment thread with **Send to Claude** checked and say what should change. Claude can then make the edit in the doc itself. The checkbox decides who a comment is for: a collaborator such as the deal owner unchecks Send to Claude to post a question for you, and you leave it checked on your reply when you want Claude to revise the review. State the change in the reply, since that message is the instruction Claude acts on.